**`/search` and `/digest` compared**

Anthropic's Enterprise Search plugin has two commands. Both draw on the tools that a user has connected, which the plugin calls sources, but they serve different needs.

| | `/search` | `/digest` |
|---|---|---|
| Invoked as | `/enterprise-search:search` | `/enterprise-search:digest` |
| Job | Searches across all connected sources in one query | Generates a daily or weekly digest of activity across all sources |
| Options | `from:`, `in:`, `after:`, `before:`, `type:` | `--daily`, `--weekly` |

The search command takes a question, optionally with filters. The five filters are applied across the native query syntax of each connected tool.

```
/enterprise-search:search from:sarah about:budget after:2025-01-01
/enterprise-search:search decisions made in #product this week
```

The digest command takes a time span. With `--daily` it reports what happened today across all sources, and with `--weekly` it produces a weekly rollup grouped by project or topic. A digest highlights action items, decisions and mentions of the user, and it groups activity by topic so that it can be skimmed.

```
/enterprise-search:digest --daily
/enterprise-search:digest --weekly
```

The plugin's README illustrates three workflows with made-up examples, and they show which command suits which situation. Two of them use search: finding when a decision was made ("when did we decide to switch to Postgres?") and finding an expert on a topic ("who knows about our Kubernetes setup?"), where the answer rests on message history and doc authorship. The remaining one, catching up after time off, uses `/enterprise-search:digest --weekly`.